**Q: I read that Quantium works with Snowflake and Databricks. Am I right that this is mostly about data governance?**

Largely, yes, going by what Quantium's Justin Spratt said in a Claude Enterprise customer Q&A with Anthropic. He tied the relationship to customers who choose their agent layer separately from their cloud infrastructure, which he said describes the more sophisticated digital-native customers that the Australian AI and data analytics company works with. Data-platform partnerships matter in that situation, he explained: "We have a Snowflake and Databricks relationship for that reason: the governance layer and pipelines are strong, and for those customers, data governance is a gating issue." Governance is therefore central in his telling, though he credited the strength of the pipelines alongside it.